**Which processes survive on an unattended Claude Desktop SSH host**

Work that a user launched from a login outside Claude Desktop, and Claude Desktop's own terminal tabs, are left alone when a host cuts off unattended SSH remote sessions. A `nohup` job or `tmux` server started by a Claude Code engine generally isn't: the remote server shuts down and takes its engines with it, plus almost everything those engines launched. This happens when the host reaches its no-connection time limit.